Glance at the bottom of the sidebar before starting a link in Anthropic's Verification Portal. The name shown there is the organization you're signed in to, and a click on it offers others to choose from. The check is worth making because customers have no way of their own to undo the result or reassign it to another organization. That result, an AWS account, Google Cloud project, or Azure subscription tied to the organization, is a linked cloud account.